Once the last text chunk of a streamed Claude API reply has been displayed, Python code can still find out where the request diverged from the previous one. Inside the `with` block opened by `client.beta.messages.stream(...)` in the Anthropic Python SDK, with a `diagnostics` argument naming the prior response `id`, collect the final message:

```python
for text in stream.text_stream:
    print(text, end="", flush=True)
r2 = stream.get_final_message()
diagnostics = r2.diagnostics
```

On the stream itself, the event that delivers the whole cache diagnostics field is `message_start`.